Getting a fresh server certificate onto a Claude Enterprise MCP tunnel install takes no proxy restart on that install, no API call and no token, provided it uses a setup token or your own certificate authority (CA). The work is done by the daily renewal, which acts when the certificate has 30 days or less left and signs with the install's CA. If you run several installs of the stack, verify every one.